**How to group and label threads by workflow run in Claude Managed Agents**

In a Claude Managed Agents (beta) multiagent session, child threads come from two places: the coordinator delegating to an agent on its roster, or a dynamic workflow run creating threads for its own pieces of work. These steps sort them for a dashboard.

**1. Group on `workflow_run_id`.** A run's thread carries the run's ID, and so does its `session.thread_created` event. Everywhere else the field is `null`. In Python, with each thread as a dict:

```python
def origin(thread):
    if thread["workflow_run_id"] is None:
        return "not part of a run"
    if thread["agent"].get("type") == "inline":
        return "run thread, inline agent"
    return "run thread, predefined agent"
```

**2. Label from `agent`, with care.** When the agent is listed in `workflows.predefined_agents`, the thread's `agent` is that agent's snapshot, the same as on a roster agent's thread. Only `workflow_run_id` separates the two, which is why the function tests it first. An inline agent is one that the workflow defines: it has `type: "inline"` and shows the `name`, `description` and `system` that the workflow gave it. It lacks `id`, `version` and `multiagent`, so don't key labels on those fields.

**3. Route status events by `session_thread_id`.** The events `session.thread_created` and `session.thread_status_*` from a run's thread are cross-posted to the primary thread, and its thread webhooks are sent as for any child thread. Message events aren't cross-posted. Without checking `session_thread_id`, a handler could take a run thread's status for the primary thread's.

**4. Leave run threads out of the limit count.** A session has a limit of 25 child threads, and threads created for a workflow run don't count toward it.